# Three Agent Templates Compared: Tests, Documentation and Validation

The plugin-dev plugin in the anthropics/claude-plugins-official repository has an agent-development skill, and that skill includes a reference file called `triggering-examples.md`. Its template library offers ready wording for several kinds of Claude Code plugin agent, among them test generation, documentation and validation agents. All three are built the same way. A prose `description:` field in the YAML frontmatter opens with "Use this agent when you need to...", lists "Typical triggers", and closes with `See "When to invoke" in the agent body.` The body then carries a "When to invoke" section of prose bullets.

What separates the templates is their purpose and the situations they name.

**Test generation** produces tests for code that has none. Under "Explicit test request", the user wants tests for a particular function, module or feature, and the agent generates a comprehensive test suite. Under "Proactive coverage after new code", the assistant has just written code without tests and generates them before declaring the task done.

**Documentation** writes or improves docs for code, with APIs as the main case. "Explicit doc request" covers a user asking about one function, endpoint or module. "Proactive docs for new API surface" covers the moment after the assistant adds API endpoints or public functions that have no docstrings.

**Validation** checks code before a commit or merge. "Pre-commit validation" applies when the user signals readiness to commit, and the agent runs validation first and surfaces any issues. "Explicit validation request" applies when the user asks for the code to be validated.

Each template has two scenarios, and one of them is always an explicit request. In the test and documentation templates the other scenario follows work the assistant has just done, while in the validation template it follows a signal from the user.